**Q: How are part numbers handled when only one system tacks the revision on the end?**

The data-consolidate skill in Anthropic's Claude for Manufacturing plugin treats a pair such as `4471-B` and `4471-B Rev 2` as Class 4, a revision suffix mismatch. The part is the same, but one system tracks revision on the identifier and the other does not. It is detected at rung 5 of the normalization ladder, the ordered key clean-up steps, when a match appears once the suffix is stripped. The proposed fix is to strip and match, preserve the stripped revision in its own column, and report that revision data existed on one side only. The revision is never discarded. Routings (operation lists) written for a different revision are an exception and get no automatic fix.